A community radio station generates show notes from a long-running pod on Azure Kubernetes Service (AKS). Its developer wrote a background timer that trades a Microsoft Entra token for a Claude API token and swaps in a new one before it expires.

That timer can be deleted. Under Workload Identity Federation, where a workload's identity token is exchanged for a short-lived Anthropic access token, the Anthropic SDK performs the call to `POST /v1/oauth/token` and runs the refresh loop. It does so once the workload supplies the Entra token through the identity token option, which the Python SDK names `identity_token_provider`.

What remains for the station's code is the first hop: redeeming the file at `AZURE_FEDERATED_TOKEN_FILE` at Entra's token endpoint and returning the Entra access token. Where the option takes a token provider, as in Python, the SDK calls that provider again for each refresh, so the function runs repeatedly during the pod's life.